A key's SHA-256 fingerprint, in the Access Transparency log (beta, Compliance API), is 64 lowercase hex digits: the hash of its DER `SubjectPublicKeyInfo`. Anthropic publishes these values for the keys that sign the log's checkpoints.

* ECDSA P-256 key: `1dff5fe420d49743fe444a04fc17f818eea856699dec2ebbc24df15602c74a58`
* ML-DSA-65 key: `acf4766bb0f726acbfadbd97c1234eaafdc2ff8442dbc7e56f4b8ac8528d336a`

The first 4 bytes of each fingerprint give the key hash, `1dff5fe4` and `acf4766b` respectively.